Phase 5 of the Skill 9 Meta-Framework, the complete workflow in the scientific-problem-selection skill of Anthropic's Bio-Research plugin (knowledge-work-plugins repository), is Parameter Strategy. It runs Skill 4 and takes about 2-3 days. The researcher inventories all project parameters, identifies which are fixed and which are floating, and assesses whether the project is over-constrained or under-constrained. The remaining steps are to select a strategic fixed parameter, plan flexibility for contingencies, and create a 2-page Parameter Strategy Document.